**Isn't a Managed Agents agent a throwaway object that I rebuild for each conversation? That's how I've drafted my Go service.**

That draft should change. In Claude Managed Agents, the agent returned by `client.Beta.Agents.New` is reusable and versioned, so create it once, outside the request path, and refer to it afterwards. Two of its fields let a session run on one specific version: `agent.ID` and `agent.Version`.

```go
Agent: anthropic.BetaSessionNewParamsAgentUnion{
    OfBetaManagedAgentsAgent: &anthropic.BetaManagedAgentsAgentParams{
        ID:      agent.ID,
        Version: anthropic.Int(agent.Version),
    },
},
```

The ID goes in as is, while the version is wrapped in `anthropic.Int`. An update that changes the agent creates a new version, and each version is immutable. If you use Go SDK 2.16.0 or earlier, the union field is named `OfBetaManagedAgentsAgents`.